**Steps 4 to 7 of modernize-assess, in order**

The `modernize-assess` command in the code-modernization plugin for Claude Code assesses one legacy system, `legacy/$system`, in seven steps. The first three take an inventory, fingerprint the technology and run three analysis subagents. The last four proceed as follows.

**Step 4, production runtime overlay (optional).** Claude looks for telemetry: an APM MCP server, batch logs, or runtime exports the user can supply. With it, Claude gathers the p50/p95/p99 percentiles for key jobs or routes, tags every domain with wall-clock cost and p99/p50 variance, and adds a small Runtime Profile table. Without it, the assessment notes the absence and the work continues.

**Step 5, documentation gaps.** What the code does is set against what the README, docs and comments say. The result is a list of the top 5 behaviors or subsystems that a new engineer would need explained.

**Step 6, writing.** Secrets come first. Since `ASSESSMENT.md` is shared and committed, credential values stay out of it, and masking applies to every section regardless of which agent reported the finding; Technical Debt, for instance, quotes hardcoded config. Security Findings carries the pointer "Credential inventory in SECRETS.local.md (gitignored; not for sharing)". The document closes by recommending Rehost, Replatform, Refactor, Rearchitect, Rebuild or Replace, with a one-paragraph rationale and the command that the choice routes to. Claude also saves the legacy-analyst subagent's domain diagram as `analysis/$system/ARCHITECTURE.mmd`.

**Step 7, finish.** Claude refreshes the report and tells the user that the assessment is ready.